**Static versus interactive charts in the claude-tag-data-viz graphing skill**

The graphing skill in anthropics/claude-tag-plugins offers two output routes. On both, Claude writes the chart code and makes the design decisions, while the chartkit kit (imported as `ck`) keeps typography, background-derived color, the title and caption frame, and offline HTML packaging consistent.

| | Static | Interactive |
|---|---|---|
| Formats | PNG, SVG | Self-contained HTML |
| Library | matplotlib | Recharts, from `window.Recharts` |
| Final call | `ck.save` | `ck.write_html` |

A static script calls `c = ck.theme()`, creates `fig, ax = plt.subplots(figsize=(10, 5))`, and plots with `c.accent`, `c.secondary` or `ck.palette(...)`. It ends with `ck.finish(ax, title=..., subtitle=..., source=...)` and `ck.save(fig, "out/report", formats=("png", "svg"))`.

An interactive chart is a component in plain `React.createElement`, with no JSX and no build step:

```python
component = """
(function () {
  var e = React.createElement
  var R = window.Recharts
  var DATA = window.__CHART_DATA__
  function App() {
    return e(R.ResponsiveContainer, { width: "100%", height: 420 },
      e(R.LineChart, { data: DATA },
        e(R.CartesianGrid, { stroke: "GRID", vertical: false }),
        e(R.XAxis, { dataKey: "x" }), e(R.YAxis, null),
        e(R.Tooltip, null),
        e(R.Line, { dataKey: "y", stroke: "ACCENT", strokeWidth: 2.4,
                    dot: false, isAnimationActive: false })))
  }
  ReactDOM.createRoot(document.getElementById("root")).render(e(App))
})()
"""
ck.write_html("out/report.html", data, component, title="What the chart shows")
```

`GRID` and `ACCENT` stand in for real theme colors, which must be substituted. Keeping `isAnimationActive: false` makes the chart complete the moment the file opens. The full signature is `write_html(out, data, component_js, title, bg, font)`. It inlines React, ReactDOM, react-is and Recharts from `third_party/`, which lets the page open offline, and the component takes its data from `window.__CHART_DATA__` and renders into `#root`.